Choosing a model for a workload billed through AWS on Anthropic-managed infrastructure means picking from these IDs. Haiku comes as `claude-haiku-4-5` and `claude-haiku-5-5`. Sonnet comes as `claude-sonnet-4-6`, `claude-sonnet-5`, `claude-sonnet-5-5` and `claude-sonnet-5-6`. The Opus versions are `claude-opus-4-6`, `claude-opus-4-7`, `claude-opus-4-8`, `claude-opus-5`, `claude-opus-5-5` and `claude-opus-5-6`, plus `claude-opus-4-5`, which is deprecated. Fable is offered as `claude-fable-5`, `claude-fable-5-1` and `claude-fable-5-2`. Together these make up the model catalog of Claude Platform on AWS.